**Q: I've heard that once you wire up one feature in the Zoom Meeting SDK for Windows, the rest work basically the same way. True?**

That is the view of the `zoom-meeting-sdk-windows` skill, which ships in the partner-built Zoom plugin in Anthropic's knowledge-work-plugins repository. It describes the SDK architecture as consistent, with every feature following the same 3-step pattern: get the controller, implement an event listener, then register and use it. Controllers are singletons, and event listeners use the observer pattern. The skill's conclusion is "Once you learn the pattern, you can implement any feature." The pattern is taught in its SDK Architecture Pattern document at `concepts/sdk-architecture-pattern.md`.